`org:admin` on an access token does not by itself allow managing admins through the Admin API. Managing admins means inviting an admin, giving a member the admin role, or changing or removing an admin in a Claude Console organization. A token from a federation rule can't do this even with that scope. A token from signing in with the `ant` CLI can, if the signed-in user is an admin. When IP allowlisting is on, that token must be used from an address on the list.